**Low reach on one campaign, low click-through on another. Same fix?**

Mostly different fixes, going by the funnel table in the performance-report skill of Anthropic's Marketing plugin. Low impressions or low reach signal a problem at the Awareness stage, where the levers are budget, targeting, channel mix and creative format. Low CTR (click-through rate) or low engagement signals a problem one step later, at the Interest stage, where the levers are ad creative, headlines, content hooks and audience targeting. Targeting and creative show up in some form in both lists. Budget and channel mix appear only under Awareness, while headlines and content hooks appear only under Interest.